Knowing that a value was computed is not enough to place it in the Allotrope Simple Model (ASM); its origin decides the document. If a processing algorithm produced it, the destination is `processed-data-document`. If it was computed from other measurements, the destination is `calculated-data-document`. This two-way split is the "A COMPUTED VALUE?" branch of the decision tree in the field classification guide that accompanies the instrument-data-to-allotrope skill of the Bio-Research plugin.